**Background work in Claude Code, versions 2.1.212 to 2.1.214**

Claude Code, the agentic coding tool that runs in the terminal, can keep sessions running in the background. These sessions appear as rows in the agent view, the list shown by `claude agents`. Version 2.1.212 gave users more routes into that background.

The first route was `/fork`. Before 2.1.212, the command launched a subagent inside the current session. From 2.1.212 it copied the conversation into a new background session with its own row in `claude agents`, and the user kept working in the original. The older in-session subagent remained available under a new name, `/subtask`. When the session had no title, the copy was named after the user's prompt so that the row was recognizable.

The second route was `/resume`. Typed in the agent view, it began opening a picker of past sessions, including sessions that had been deleted from the list. The chosen session resumed as a background session.

A third change needed no command. MCP tool calls that ran longer than 2 minutes began moving to the background automatically so the session stayed usable. The environment variable `CLAUDE_CODE_MCP_AUTO_BACKGROUND_MS` configures that threshold or disables the behavior.

Version 2.1.214 then made forks easier to tell apart from resumed sessions. SessionStart hooks had reported the source `"resume"` when a session began as a fork, and they switched to reporting `"fork"`. The same release added reasoning effort to the `subagentStatusLine` payload, so custom agent rows could render both model and effort. It also added an ISO `modified` timestamp to memory file frontmatter.